Who is on the team, what they are working on now, what is coming next quarter and what limits apply: these four answers are what a user brings to a capacity plan in Anthropic's Operations plugin. The limits include budget, hiring timeline and skill requirements. Current work can be supplied as an upload from a project tracker or as a description. The skill that requests them is `/capacity-plan`, in the knowledge-work-plugins repository.